An entry written as `host:port` in the firewall allowlist exported from Claude Desktop on third-party (3P) comes from a URL that an admin set. Hosts that Anthropic spells out use HTTPS on 443 unless noted, but admin-configured URLs may point to a different port, and one of them may use plain `http://`. That setting is `otlpEndpoint`. Another configurable URL that can carry its own port is `inferenceGatewayBaseUrl`, whose host serves model inference for a gateway provider.